**BashTool sandbox mode and web-to-CLI teleport in Claude Code 2.0.24**

Sandbox mode for the BashTool, the Claude Code tool that runs bash commands, was released in Claude Code 2.0.24 on October 20, 2025. The release named two platforms for it, Linux and Mac. Version 2.0.24 also gave Claude Code on the web support for teleport in the direction from the web to the CLI, the command-line interface of Claude Code.